Submitting a plugin to the Claude plugin directory doesn't end the checking. The directory follows a branch or tag of your repository, and whenever it picks up a new commit from there, the plugin's files are checked once more and a security scan is run. This recurring step after submission is called the scan. To see what it found, look at your plugin's page in the developer portal, whereas the earlier validation report is shown in the submission form.